Opus 4.7 marks the point in the Claude Opus line where `temperature`, `top_p` and `top_k` stop being allowed in a request. That model and the later ones return a 400 whenever one of the three appears, and sending the default value is no exception. In the `anthropic` Python SDK 1.x, `extra_body` merges fields into the request JSON unchanged, so using it to pass a sampling parameter to Claude Opus 4.7 or later produces the same 400. The parameter has to be left out.